**Keeping outside text out of later sessions' memory**

An instruction hidden in a ticket or webpage can outlast the session that read it if the agent saves it. On Claude Managed Agents (beta), whatever lands in a memory store is treated by subsequent sessions as trusted. The default access mode, `read_write`, permits such saves. For an agent exposed to any text from outside your team, and with no real need to record anything, the attachment mode to choose is `read_only`.